**What happens on the API side when someone clears their Claude in Chrome history?** Curious whether a monthly manual pull leaves gaps.

The result depends on the kind of conversation. A local session that was already captured stays in the Compliance API (Claude Enterprise) when the user deletes the conversation or the scheduled shortcut that started it, a scheduled shortcut being a saved prompt that runs on a schedule. For a remote session (Cowork in the cloud) or a chat, the API stops returning message content once the user deletes it.

Retention is a second way to lose data, since it can remove conversations before you export them. Anything removed between pulls is a gap, so run the export on a regular schedule.